`scheduled_task_id` is a response field on Compliance API remote sessions (Claude Enterprise only), and the list endpoint offers no filter on it. Its value starts with `trig_` and identifies the Cowork scheduled task whose run started the session, although that task might no longer exist. A `null` means that no task is recorded, which is possible even when a task started or ran in the session. The task's name and schedule appear in no session field.